**Applying no domain restriction to a Managed Agents web tool**

To give `web_search` or `web_fetch` no per-tool domain restriction in Claude Managed Agents (beta header `managed-agents-2026-04-01`), leave `allowed_domains` and `blocked_domains` out of the config entry or send `null` for them. This Python entry omits both:

```python
{"name": "web_fetch", "max_content_tokens": 50_000}
```

An empty list does not express "no restriction". The API answers it with a 400 `invalid_request_error`, with a message such as `allowed_domains: Empty list of domains is ambiguous. Provide at least one domain or null.`